**Missing folder after a Claude Desktop migration**

A missing folder in a Claude Desktop session or project, after a migration from a cloud provider to Claude Enterprise, doesn't mean lost files. They remain in their original location, and the fix is to attach the folder again. Claude may refuse the folder. In that case the user asks the IT team which folders are allowed and moves the files into one of them.